An insurance broker's tooling team has written its own careful resend logic for a quote-comparison plugin. It only works if one call in their code equals exactly one request on the wire, and their uploaders are written in Go and TypeScript, plus one shell script.

The SDKs for Claude Platform retry failed requests by default, so a Plugins API upload can go out up to three times. To send one request per call, set `max_retries` to `0` on the client that uploads. The name differs by language:

- TypeScript and PHP: `maxRetries`
- Java: `.maxRetries()`
- C#: `MaxRetries`
- Go: `option.WithMaxRetries()`

The shell script uses the `ant` CLI, which has no option that turns retries off. An upload that must be a single request therefore belongs in one of the SDK clients with retries set to `0`.